**What to unset and what to set in a customer's sandbox**

A sandboxed client might ignore the Linked billing customer's profile if another credential is still around, since each one can win over the profile. Clear them out: Claude Code's `apiKeyHelper` setting and `CLAUDE_CODE_OAUTH_TOKEN` variable, `ANTHROPIC_AUTH_TOKEN`, `ANTHROPIC_API_KEY`, and anything else that authenticates. Two variables direct the client to the profile holding the customer's access token: give `ANTHROPIC_PROFILE` the value `customer`, and give `ANTHROPIC_CONFIG_DIR` the path of the configuration directory. Claude Platform OAuth is a Beta Service.